**Decision guide: which Claude Cowork feature fits your design work?**

Engineers writing design documents in Claude Cowork can choose among skills from the Engineering plugin, connectors that link Claude to other tools, and scheduled tasks. Match the need to the feature.

| You need to | Use |
|---|---|
| Draft a full proposal in your RFC template, with prior art from the wiki | `/system-design` |
| Write an architecture decision record (ADR), or evaluate one | `/architecture` |
| Ground the proposal in the real code and past ADRs | GitHub connector |
| Pull the RFC template and publish to a design-review database | Notion connector (optional) |
| Turn incoming one-pagers into drafts on a timetable | Scheduled task |

**Between the two skills.** `/system-design` designs systems, services and architectures, and is the starting point for an RFC. `/architecture` is the choice when the deliverable is an ADR. When an admin manages plugins and has not made Engineering available yet, a plain design-doc prompt still works.

**Between the two connectors.** GitHub supplies input: by reading the relevant code and earlier ADRs, Claude describes the system as it actually is. Notion serves both ends, providing the template and receiving the draft, and the workflow does not depend on it.

**Between one-off and recurring.** For a single RFC, prompt Claude directly. For a steady stream of ideas, ask Claude to set up a scheduled task or open Scheduled in the sidebar. A task running weekdays at 9am can check `RFCs/inbox` for new one-pagers, run `/system-design` on each, and write a structured first draft to a numbered folder under `RFCs/`.